An event that no signed checkpoint covered within a wait of up to one minute is reported as not yet covered when you verify a file of events against Anthropic's beta Access Transparency transparency log. The first response is to retry later. Seeing that result for the same event on two attempts separated by a day or more is different: it counts as a verification failure and gets escalated the way exit status `1` would be. This behavior belongs to `axt-verify events FILE`, which signals the uncovered case with exit status `3`.